Developers looking for an off switch or a token budget for reasoning will find neither on Claude Sonnet 5.6. The decision about whether to think, and at what length, belongs to the model. That leaves two valid forms for a Messages API request: drop the `thinking` field (`Thinking` if you use the C# or Go SDK), or send `thinking: {"type": "adaptive"}`. Both forms run the mode called adaptive thinking, and Claude Sonnet 5.6 supports no other.